**Lowering cost while quality holds: what the proposer must know**

Suppose the agreed goal for a Claude-powered app is lower cost with eval quality held steady. A subagent told nothing about that could propose an edit aimed at the wrong number. It needs the round's target metric, which in the first round is the agreed goal plus its guardrail metrics. It also needs the artifact as it currently stands and the list of what is in scope and off-limits. All three go to the hill-climbing analyzer every round.